A ClaudeTag bundle can be created, fetched, updated and listed through the Anthropic Go SDK, though the bundle service provides no method to delete one. Creation is a POST to /v1/organizations/claude_tag/bundles that yields a `*anthropic.BetaClaudeTagBundle`, and listing is a GET to that path that yields a `*pagination.PageCursor` of bundles. The beta methods are `New` and `List`, alongside `Get` and `Update`, on `client.Beta.Organization.ClaudeTag.Bundles`.

```go
// newParams: anthropic.BetaOrganizationClaudeTagBundleNewParams
bundle, err := client.Beta.Organization.ClaudeTag.Bundles.New(ctx, newParams)

// listParams: anthropic.BetaOrganizationClaudeTagBundleListParams
page, err := client.Beta.Organization.ClaudeTag.Bundles.List(ctx, listParams)
```